**Do I always have to get fresh tokens when I correct the domain or ID on a Claude Enterprise MCP tunnel? I assumed any change meant redoing credentials.**

Not always. If the domain was the only wrong value, you need no new credentials and can move directly to deploying the correct value.

You can also skip the credentials stage when all three of these conditions hold:

* The install's connect token is on the correct tunnel's page in claude.ai.
* The install's certificate authority (CA) fingerprint is on that page and isn't revoked.
* Setup never passed with a setup token from another tunnel.

If the tunnel ID was wrong and even one condition fails, work through the credentials steps for the correct tunnel before you deploy.